A legal-research assistant lets users fix a typo in a question they asked ten turns ago. The app overwrites the old message in the stored conversation and resends everything to the Claude API. Since the switch to a Claude model with preserved thinking, some of those resent requests fail with a 400 error.

The overwrite explains it. On models with preserved thinking, changing an earlier message invalidates every thinking block (Claude's returned reasoning) that comes after it, and the request can then get a 400 error. Two other changes have the same effect: rebuilding the system prompt or the tools, and summarizing earlier turns in place.

The team makes the history append-only. A correction is now sent as a new message at the end, and earlier turns stay exactly as they were.